A startup script that looks up organization limits for each model string in its configuration should expect two outcomes from the Claude Rate Limits API. For any model that the organization can access, the lookup finds the model's rate limit group and returns that entry. For a string that matches no group, the response is an error with status 404. Both cases come from the `model` query parameter, as in the Python SDK call `client.organization.rate_limits.list(model="claude-opus-5-6")`, which needs Admin API credentials.